Bike-share support replies are short, so the developer of the help bot capped output at 4096 tokens on Claude Sonnet 5.5 and switched off deliberation before each answer. She wants equally light behavior on Claude Opus 5.6.

Her `between_tools` thinking type, which turns off up-front thinking on Claude Sonnet 5.5, returns a 400 error on Claude Opus 5.6, where thinking is always on. Two adjustments replace it. A lower effort level makes the model think less, and a higher `max_tokens` leaves room for thinking, which counts toward that limit.

The Messages API request on Claude Sonnet 5.5:

```json
{
  "model": "claude-sonnet-5-5",
  "max_tokens": 4096,
  "thinking": { "type": "between_tools" },
  "messages": [{ "role": "user", "content": "..." }]
}
```

The same request on Claude Opus 5.6:

```json
{
  "model": "claude-opus-5-6",
  "max_tokens": 16000,
  "output_config": { "effort": "low" },
  "messages": [{ "role": "user", "content": "..." }]
}
```